**A planning conversation: can our current workspace take Enterprise Frontier Safeguards?**

Priya and Tomás run the Claude Platform integration at a company approved to offer Enterprise Frontier Safeguards (EFS) to its customers.

**Priya:** Customer requests already flow through one workspace. Do we have to build another?

**Tomás:** No. EFS can be enabled on an existing workspace, through a separate procedure that covers existing workspaces and Legacy Zero Data Retention (ZDR). The catch involves Access Transparency, the record of Anthropic personnel accessing covered data. Since ours carries traffic, some requests can remain outside that coverage for as long as they're kept.

**Priya:** We also have Claude Managed Agents sessions open in there.

**Tomás:** Those would be affected directly. An EFS workspace refuses some features, and new Managed Agents sessions are among them. The sessions that already exist stop accepting new messages.

**Priya:** And the nightly batch job?

**Tomás:** That depends on our organization. With Legacy ZDR, the workspace refuses new batches. Without it they aren't refused, but Anthropic keeps their prompts and responses somewhere other than our bucket.

**Priya:** Suppose we sign a customer who isn't eligible for EFS.

**Tomás:** Before we serve them, we create a separate workspace with EFS off and Human Review on. Human Review is an Anthropic team's review of what safety monitoring finds. In that workspace, any model that requires 30-day data retention needs the **Anthropic managed** card, which is the Claude Console's option for storage that Anthropic runs.

**Priya:** Then I'll list every agent session and batch job before we change anything.